Devon looks after software for a small architecture firm. A colleague has asked to add a plugin that scouts for agent tools, and Devon wants to know what comes with it and what address it connects to.

The plugin is KitScout, and its Claude Marketplace listing shows four components under "What's included." One is a connector named Kitscout, which connects to `mcp.kitscout.dev`. The other three are skills:

- `before-you-build`, for use before writing code when a user asks to build or automate something new
- `check-my-stack`, which checks the user's installed MCP servers and Claude Code plugins and suggests replacements
- `find-agent-tools`, for when a user asks which tool to use, wants to connect an app to their agent, or is about to install a tool found on the web

Devon can give the colleague that list and the single address the connector uses.